**Q: When the rebalance math works out to something like 41.7 shares, what does Anthropic's portfolio-rebalance-review skill do with that?**

It flags the number. The portfolio-rebalance-review skill in Anthropic's Claude for Financial Advisors plugin tells Claude to run an execution feasibility check before finalizing a draft rebalance plan. The rule for that check is "flag, don't silently assume." Where a computed share count is fractional, Claude is told to note it and to suggest either whole shares or a dollar-based order. The dollar-based option is conditional, since it applies only if the custodian supports that kind of order. The advisor therefore sees the issue called out in the draft and decides how to handle it.